**Q: I'm building a little coding helper on Claude, and right now I glue "always show Python examples" onto the front of every user question. Feels hacky. Where does that text belong in TypeScript?**

It belongs in the system prompt, the standing instructions that give Claude its role. In the Claude API TypeScript SDK, that is the top-level `system` field of `client.messages.create`, which sits beside `model`, `max_tokens` and `messages` and accepts a plain string. With the role moved there, `messages` holds only what the user asked.

```typescript
const response = await client.messages.create({
  model: "claude-opus-5-6",
  max_tokens: 16000,
  system:
    "You are a helpful coding assistant. Always provide examples in Python.",
  messages: [{ role: "user", content: "How do I read a JSON file?" }],
});
```